**`NewBetaToolFromJSONSchema`, `NewToolRunner`, `RunToCompletion`: the sequence**

These three calls, in this order, form the beta tool runner pattern of the Anthropic Go SDK. The first defines a tool, the second creates the runner, and the third runs the conversation. Only the first and third return an error.

```go
tool, err := toolrunner.NewBetaToolFromJSONSchema("get_weather", "Get current weather for a city", handler)
if err != nil {
    log.Fatal(err)
}

runner := client.Beta.Messages.NewToolRunner([]anthropic.BetaTool{tool}, params)

message, err := runner.RunToCompletion(ctx)
if err != nil {
    log.Fatal(err)
}
```

Here `handler` is the tool's function and `params` is an `anthropic.BetaToolRunnerParams`.